`data/connect-token` gets overwritten when you store a replacement connect token for a Claude Enterprise MCP tunnel on Docker Compose. Make sure your secrets manager holds the old token first, and keep it there until it's revoked. Then run this from the install's deployment directory:

```bash
(
  sudo -v && printf 'Connect token: ' && read -rs TOKEN; echo
  [ -n "$TOKEN" ] && printf %s "$TOKEN" |
    sudo install -m 0400 -o 65532 -g 65532 /dev/stdin data/connect-token &&
    sudo ls -l data/connect-token
)
```

The listing at the end shows the current time and a size above zero.